The Extend plugin for Claude, a document-processing plugin in the Claude marketplace, includes four webhook tools. Two are named for creation: `create_webhook_endpoint` and `create_webhook_subscription`. The other two are named for deletion: `delete_webhook_endpoint` and `delete_webhook_subscription`. The names refer to two objects, a webhook endpoint and a webhook subscription, and each object has one create tool and one delete tool among these four.